**Q: I came across something called OpenLens while browsing Claude plugins. What is it for?**

OpenLens is a listing in the Claude plugin marketplace, found at claude.com/marketplace/plugins/openlens. It measures how a brand appears in AI-generated answers, meaning the responses that AI platforms give to their users. The listing's tagline is "Track your brand's visibility across every major AI platform." The page carries an "Add to Claude" link, and once OpenLens is connected to Claude, a user can check the brand's visibility on platforms such as ChatGPT, Gemini and Perplexity.